An engineer at a game studio, who holds the admin role in the studio's Claude Console organization, needs to look at two character-dialogue messages that Anthropic flagged. It is a one-off check from her laptop, and she has no service set up for it.

CLI sign-in fits. On Claude Platform, the Safety Cases API (beta, part of the Compliance API) reads flagged messages with an access token that has the `flagged_messages:read` scope, and this command gets one:

```bash
ant auth login --profile flagged-messages --scope flagged_messages:read
```

The sign-in has a side effect beyond her terminal. It makes `flagged-messages` the active profile for every client on that computer. The profile's token can do nothing except read flagged messages, so other requests that use it fail. If her local dialogue-generation script starts returning errors after the sign-in, the changed profile is the thing to check.